**Worked example: examining a legacy portfolio with J.P. Morgan Asset Management (55ip)**

Suppose that an advisor at an existing 55ip client firm is recommending a new investment strategy to someone who has held the same investments for a long time. Those holdings have appreciated, so the portfolio contains embedded gains, meaning increases in value that have not yet been realized by selling. The advisor has added the J.P. Morgan Asset Management (55ip) connector to Claude.

**Framing the question.** The advisor wants to know what taxes might follow from moving the existing holdings into the recommended strategy. Evaluating the potential tax implications of that kind of move, called a portfolio transition, is what the connector is for.

**Recognizing the case.** Appreciated or legacy holdings are among the situations named in the connector's Claude marketplace listing. It suggests using 55ip to assess how a portfolio with embedded gains may shift toward a new strategy while managing the potential tax consequences.

**Looking at several scenarios.** Instead of studying a single outcome, the advisor compares tax-budget scenarios. One might assume a lower estimated level of realized capital gains and another a higher one. The listing suggests reviewing multiple potential scenarios in this way, so that the advisor understands how each estimated level could affect the proposed transition.

**The tools involved.** Throughout the exercise, Claude has four tools from the connector to draw on. Two begin with "generate": `generate_proposal` and `generate_proposal_pdf`. The other two begin with "get": `get_proposal_status` and `get_proposal_results`.